Chen's geography flashcard server speaks the Model Context Protocol (MCP). While building a card, it needs a short model-written answer, and he would like the client to produce it.

Sampling, a server's request for a model message, does this. In the MCP 2026-07-28 specification it goes through Multi Round-Trip Requests (MRTR), as an entry in the `inputRequests` map of an `InputRequiredResult`:

```json
"capital_of_france": {
  "method": "sampling/createMessage",
  "params": {
    "messages": [
      {
        "role": "user",
        "content": { "type": "text", "text": "What is the capital of France?" }
      }
    ],
    "modelPreferences": {
      "hints": [{ "name": "claude-3-sonnet" }],
      "intelligencePriority": 0.8,
      "speedPriority": 0.5
    },
    "systemPrompt": "You are a helpful assistant.",
    "maxTokens": 100
  }
}
```

The client retries with a matching `InputResponses` entry carrying `role`, `content`, `model` and `stopReason`:

```json
"capital_of_france": {
  "role": "assistant",
  "content": { "type": "text", "text": "The capital of France is Paris." },
  "model": "claude-3-sonnet-20240307",
  "stopReason": "endTurn"
}
```

Chen's server takes the card's answer from `content`.